List Bundle Domains, the beta Claude API endpoint that lists the hosts a Claude Tag Bundle allows or blocks, can be called from curl. `$BUNDLE_ID` holds the Bundle's identifier, and `$ANTHROPIC_API_KEY` holds the API key, which is passed as a Bearer token in the `Authorization` header:

```bash
curl https://api.anthropic.com/v1/organizations/claude_tag/bundles/$BUNDLE_ID/domains \
    -H 'anthropic-version: 2026-10-21' \
    -H 'anthropic-beta: experimental-claude-tag-2026-10-21' \
    -H "Authorization: Bearer $ANTHROPIC_API_KEY"
```